`wrun_` is the prefix of every dynamic workflow run ID in Claude Managed Agents (beta). The ID arrives as `workflow_run_id` on `workflow_run.created`, the event announcing a run that the session's agent has started. Two descriptive fields come with it. The run's `name` is either written by the model or assigned by the server. Its `description` is `null` whenever the workflow supplies none, so display code has to cope with an absent description.